An accounting software vendor wants Claude, working from Slack, to change its API code and consult its user guide without editing it. A developer drafts a config that names the API repository twice, once for writing and once for reading, assuming both grants are needed.

The duplicate is unnecessary and not allowed. A Claude Tag Bundle, which grants Claude GitHub access wherever it is attached in Slack, holds two lists. In the Claude Tag API (beta, Claude Enterprise organizations only), `repositories` is the write access list, and write access includes reading. `read_only_repositories` is the read-only list. The lists can't overlap, so each repository belongs in one of them:

```json
{
  "type": "bundle_repositories",
  "bundle_id": "capp_011CZkZjLP1cWxj5EtMmdgbq",
  "repositories": ["acme-labs/*", "acme/api"],
  "read_only_repositories": ["acme/docs"]
}
```

Through this Bundle, Claude reads and writes `acme/api` and only reads `acme/docs`.